A woman who has just married a U.S. citizen sits at the kitchen table with her husband and a stack of immigration paperwork, and he also needs to apply for a passport. They want help working through official forms inside the chat tool they already use.

Basic Docs is a plugin listed on the Claude marketplace for filling out government forms with Claude. Its listing names the forms it covers: the W-9, the I-9, USCIS forms like the I-130 and the N-400, and the U.S. passport application, known as the DS-11. The couple can add it from the listing page at claude.com/marketplace/plugins/basic-docs, which has an "Add to Claude" button. The listing says Basic Docs is not legal advice and hands nothing in, so submitting the forms remains their job.